Code Review, the managed service in which Claude reviews GitHub pull requests, lets you merge while its findings are still open, unless the repository's own rules block the merge. The case to watch for is GitHub branch protection. If it requires conversation resolution before merging, you must resolve the thread of each Code Review finding before the merge can go ahead.